**Q: How long should I expect to wait for a Claude message batch? And is it guaranteed to finish eventually?**

Processing on the Message Batches API can last up to 24 hours, although many batches finish sooner and most are done in less than 1 hour. Three things influence the actual time: how large the batch is, the current demand, and your own request volume.

Completion is not guaranteed. A batch can expire without finishing inside the 24 hours. When you retrieve results, each request's `result` field reports its outcome, and `expired` is one of the possible values, so have your code look for it.